# Questions developers ask before their first orchestration mode run

These answers cover `orchestration_mode.py`, Anthropic's Python example for the Claude API. It runs `claude-opus-5-6` with a switchable mode under which substantive requests fan out to parallel subagents. The switch relies on mid-conversation system messages, which need a supporting model and platform.

**How do the agents know which project to work on?**
They work in the directory where you launch the script. To review a repository, change to its root and start there:

```bash
python orchestration_mode.py "Review this repository for flaky tests and propose fixes."
```

**Do I have to pass a prompt?**
No. The quoted text becomes `sys.argv[1]` and is used as the task. If you leave it off, the default task asks the agent to explore the current directory and review it thoroughly, covering what it does, code-quality issues and concrete improvements.

**Are the shell commands isolated?**
They are not. Whatever the model writes for the bash tool executes on the local machine unsandboxed, and a fan-out has several such agents working at once. Pick both a directory and an environment that you are willing to expose. Anything past local experimentation needs sandboxing first.

**Is the cost similar to an ordinary request?**
Fan-out multiplies token usage, since one request can start many subagent conversations. Keep the mode for work that is worth that.

**Can this file serve real workloads as it stands?**
It is small on purpose. A harness built for real use would typically gain sandboxed orchestration scripts, durable journaling and budget enforcement. For the journal, that means exchanging the local JSON file for a store that outlasts process restarts and tolerates simultaneous writers on different machines.